**Avoiding a package install altogether**

A plugin bound for the Claude plugin directory doesn't need an install step if the code it depends on is already part of the plugin folder, the folder that contains `.claude-plugin/plugin.json`. That code can be committed as source files or as a bundled file. The form to stay away from is a committed `node_modules` folder, which validation blocks when it appears next to `package-lock.json`.